# Troubleshooting raw JSON schemas in the Claude TypeScript and Go SDKs

These entries cover structured outputs, the Claude API feature that makes a response follow a JSON schema, when the schema is sent as plain JSON. In TypeScript, that is done with the helper `jsonSchemaOutputFormat()` in a `client.messages.parse()` call.

**`parsed_output` has type `unknown` (TypeScript).**
The schema was probably imported or generated, and for such schemas `unknown` is the expected type. Inference happens when the schema is declared with `as const`:

```typescript
format: jsonSchemaOutputFormat({
  type: "object",
  properties: { name: { type: "string" } },
  required: ["name"],
  additionalProperties: false
} as const)
```

**The schema sent is not the one I wrote (TypeScript).**
Transformation is on unless you disable it: `jsonSchemaOutputFormat()` applies the same transformation as the Zod-based `zodOutputFormat()`. To send your schema object untouched, add a second argument:

```typescript
format: jsonSchemaOutputFormat(schema, { transform: false })
```

Check an untransformed schema first, because unsupported features make the API return a 400 error.

**A number below my `minimum` got through (TypeScript).**
The API does not support the `minimum` constraint, and `jsonSchemaOutputFormat()` performs no validation of the response, so nothing caught the violation. Response validation is something `zodOutputFormat()` does and this helper does not. Either test the value in your own code or use `zodOutputFormat()`.

**I want the SDK to transform my map schema (Go).**
A Go raw schema is a `map[string]any`. To get the SDK's transformation for it, run the map through `BetaJSONSchemaOutputFormat()`, which is used on the beta API. The two languages therefore call for opposite actions: TypeScript code opts out of transformation with `{ transform: false }`, while Go code asks for it with `BetaJSONSchemaOutputFormat()`.